Posting another person's physical or email address without their explicit permission counts as unacceptable behavior, as does publishing other private information of theirs on the same terms. So do harassment in public or in private; trolling, insults, derogatory comments and personal or political attacks; and sexualized language or imagery and any kind of sexual attention or advance. A closing example reaches other conduct that "could reasonably be considered inappropriate in a professional setting". These examples appear in `CODE_OF_CONDUCT.md`, the Code of Conduct of anthropics/claude-code-playground.